**We have two Claude API organizations, and I was going to match up their rate-limit entries by the entry `id`. Also, each entry has an `id` and a `group.id`. Aren't those the same thing?**

They are two different identifiers, and matching on the entry `id` won't work across organizations. In the response of `GET /v1/organizations/rate_limits` (beta organization API), the top-level `id` identifies the rate-limit entry. It stays stable inside one organization, but another organization will have different values. The rate-limit group that the entry applies to has its own identifier, found at `group.id`. Storing an entry `id` for reuse is fine as long as you use it within the organization it came from.